An online auction house has scaled up the connector between Claude and its lot database until it runs as many tunnel clients as are allowed. It was installed with Helm, and the engineer now has a new route to deploy. He asks whether running at the maximum calls for any adjustment.

It does. When a Helm install of the MCP tunnel stack in Claude Enterprise must run at the tunnel client limit, its rollout strategy needs to be changed. The new route itself, like any new setting, is deployed through the procedure for applying a change.

Helm commands for the tunnel use `values.yaml` and the name `mcp-tunnel` unless the install has another name. The tunnel's maximums are listed under Limits and credentials, at https://platform.claude.com/docs/en/agents-and-tools/mcp-tunnels/claude-enterprise/limits.